**Q: How do I check which connectors our organization has blocked from being requested?**

Use the read calls for Connector Request Blocks in the Claude API's beta Organization endpoints. A Connector Request Block is set on one directory connector and keeps members from asking for it until it is removed.

```
GET /v1/organizations/connector_request_blocks
GET /v1/organizations/connector_request_blocks/{directory_connector_id}
```

The first call lists all of the organization's Connector Request Blocks, ordered with the most recently set first. When you already know the `directory_connector_id`, the second call retrieves the organization's block for that single directory connector.